Suppose a script should print a heading before each page of message batches. That job needs to see page boundaries, so it calls for finer control than `auto_paging_each`, the iterator in the Anthropic Ruby SDK that fetches Claude API pages automatically. A manual loop handles it by asking the page whether more results follow with `#next_page?` and then moving forward with `#next_page`.

```ruby
anthropic = Anthropic::Client.new
page = anthropic.messages.batches.list(limit: 20)
number = 1
loop do
  puts("Page #{number}")
  page.data&.each { |batch| puts(batch.id) }
  break unless page.next_page?
  page = page.next_page
  number += 1
end
```